A verdict in Inference hooks for Claude Enterprise is the small JSON object that the organization's AI security server returns after evaluating a request. It has to arrive within the verdict timeout, which the organization configures and which defaults to 5 seconds. This verdict lets inference proceed normally:

```json
{"action": "allow"}
```

A `deny` verdict rejects the request and supplies the reason shown to the user in its `deny_reason` field.